The inventory database behind Rosa's server sometimes drops its connection in the middle of a lookup. Her code catches every failure in one place and reports that the item was not found, so the AI client concludes that products are missing when the server merely failed to read them.

The Model Context Protocol (MCP) keeps these two situations apart. A resource is data that an MCP server shares with clients under a unique URI. In specification version 2026-07-28, servers handling resource requests SHOULD return the JSON-RPC error code `-32603` for internal errors. A resource that does not exist gets a different code, `-32602` (Invalid Params), which servers MUST return in that case.

Rosa splits her handler in two. A lookup that completes and finds no such item produces `-32602`, while a dropped database connection or another fault inside her server produces `-32603` in the `error.code` field.